If a nonconformance has no prior record, no earlier fix exists, and nothing can be said to have held. Writing `true` in that situation would mean something different, so the claude-for-manufacturing plugin's quality register record uses null instead. The contract demonstrates this with a worked example: sample data for one register row after the `ncr-writeup` skill and then the `root-cause-capa` skill have written it. That row carries the line below, and the contract notes that it differs from `true`.

```yaml
previous_fix_held: null
```